**Structured JSON output from Claude Code hooks**

Structured JSON is a response format that gives Claude Code hooks more control than exit codes alone. Its fields include:

- `decision`: approve, block, allow or deny.
- `reason`: an explanation shown to Claude.
- `continue`: used by Stop hooks, which fire when Claude finishes responding, to force continuation.
- `updatedInput`: modifies tool parameters before execution.